A Claude length limit error, shown when a message exceeds the maximum input length allowed, can still appear in rare cases on paid plans with code execution enabled, even though Claude summarizes earlier messages automatically there. Sending a very large first message is one such case. Four remedies are available: break the content into smaller chunks and process them separately, summarize or extract the key sections before sending, use Claude to first identify the most relevant portions of the content, or start a new conversation.